**My manager wants a report on activity across our organization, both overall and by user. Does the Anthropic Python SDK have calls for that, or is `client.organization.users.list` all there is?**

Look under `client.organization.analytics`. For summaries, `client.organization.analytics.summaries.list(**params)` sends GET /v1/organizations/analytics/summaries and returns `SyncPageCursor[AnalyticsSingleDayActivitySummary]`. For user activity, `client.organization.analytics.users.list(**params)` sends GET /v1/organizations/analytics/users and returns `SyncPageCursor[AnalyticsUserActivity]`.

```python
# client is an Anthropic Python SDK client; the params dicts hold request parameters
summaries = client.organization.analytics.summaries.list(**summary_params)
activity = client.organization.analytics.users.list(**user_params)
```

The similarly named `client.organization.users.list` is a different call. It goes to GET /v1/organizations/users and returns `SyncPage[OrganizationUser]` instead of activity records.